A survey-analysis product lets customers pick a dataset for an agent to examine. The developer built a watcher that scans the running job for signs of a missing dataset, worried that a mistyped identifier would surface only halfway through.

That check belongs earlier. In Claude Managed Agents (beta), files, GitHub repositories and memory stores attached to a session are called resources, and they are resolved during session creation. A bad `file_id` or an unreachable repository shows up on the create call, not mid-run. In TypeScript, with `agent`, `envId` and `fileId` already defined:

```ts
try {
  const session = await client.beta.sessions.create({
    agent: agent.id,
    environment_id: envId,
    resources: [{ type: "file", file_id: fileId }],
  });
} catch (err) {
  console.error("Session creation failed", err);
}
```

Handling the error here lets the product tell the customer about the problem before any analysis begins.